Operators who route a self-hosted Claude Managed Agents server through a proxy set in `ANTHROPIC_BASE_URL` may see a model call rejected with `400` or `422` and then sent a second time. One cause is a proxy refusing the `fallbacks` field or the header `anthropic-beta: server-side-fallback-2026-07-01`, which together request server-side fallback. On either status code, the server resends the call with both removed. The field and header are present by default with the `anthropic` provider, the only provider for which the controlling setting applies. That setting is `inference.model_fallback`, with the environment variable `CMA_INFERENCE__MODEL_FALLBACK`.